Reviewing every contract in a data room involves many files. So does drafting a privacy impact assessment (PIA) from a folder of earlier assessments, and checking third-party paper against a firm's playbook takes several steps. For legal tasks like these, which cross multiple files, apps or steps, Anthropic's guide to Claude for the legal industry recommends Claude Cowork. One sample Cowork request in the guide reads: "Review the data room contracts in Box, flag material issues, and produce a diligence summary."